**What's the fastest way to get a Claude Code policy onto every machine? I'd rather not learn a new config format.**

You won't need one. The quickest route is a file named `managed-settings.json`, placed on each machine, containing the keys you've decided to enforce. It uses the same JSON shape as an ordinary Claude Code `settings.json`.

Before adding a key, look it up in the Claude Code settings reference, where each entry says whether a managed source (an organization-deployed policy such as this file) can set it. If your devices are under MDM, your developers run cloud sessions, or you haven't picked a delivery method, compare the delivery mechanisms first, because the file is one of four.